A tutoring startup wrote one helper that attaches the same headers to every API call. After the company returns its agent server to an old release, requests for environments and skills are refused.

The helper, written for self-hosted Claude Managed Agents, sends this header:

```
anthropic-beta: managed-agents-2026-04-01,self-hosted-2026-12-01
```

A 0.17 or earlier release refuses the `self-hosted-2026-12-01` beta on environment and skill requests. When rolling back that far, have clients stop sending that value.

In the developer's steps for giving an agent access through workload authorization grants (beta), only one request needs `self-hosted-2026-12-01`: the one that adds a `wag` credential to a vault. Grants let the server get an OAuth access token for each agent that calls a protected MCP server. Releases 0.17 and earlier lack grants, so that request has no role there.